**Q: I'm new to the `k12-lesson-differentiation` skill from Anthropic's k12-teacher-skills repo. Why does it care whether my English lesson is about reading or writing before it looks anything up?**

Because the kind of standard changes how the tiers are built. Common Core (CCSS) English Language Arts standards are divided into distinct strands: Reading Literature (RL), Reading Informational (RI), Writing (W), Speaking and Listening (SL), and Language (L). The skill tells Claude to identify which strand the standard belongs to before calling the Learning Commons Knowledge Graph, the connector that supplies academic standards. The strand shapes the structure of the differentiation. As an example, the scaffold for the below-level tier looks different for a writing standard than it does for a reading standard.